A brewery group's weekly digest announces plugins that staff recently passed to each other in Claude. This week it reported a recipe-scaling plugin as a brand-new handoff, although the recipient has had it since spring.

The digest reads share objects from the Plugins API, offered to Claude Enterprise organizations through `GET /v1/organizations/plugins/{plugin_id}/shares` with an Enterprise Admin API key and `read:plugins`. A share records who the owner of a member-owned plugin gave it to:

```json
{
  "type": "plugin_share",
  "plugin_id": "plugin_01Mr2wP7sU3aJ8vX5cY6nS9t",
  "target": { "type": "organization_member", "user_id": "user_01WCz9BvGLdMYRUMmcAxMWvW" },
  "granted_at": "2026-08-20T15:12:00Z"
}
```

`type` is `plugin_share`, `plugin_id` names the plugin, and `target` identifies the recipient, here a single member. `granted_at` is when the share was given. If the owner later changes the share in claude.ai, it is the time of that change. A recent value can mean an edit to an old share, so the digest should say "shared or updated."